Knowing that two requests came from different customers is not the same as knowing who those customers are, and Anthropic needs only the first to separate traffic on the Claude API. An opaque ID sent with each customer's requests does the sorting, and it holds none of the details you provide. You therefore have no obligation to disclose identifying information about your end customers when you create or use the feature behind those IDs, which is called user profiles.